For observability, the Claude marketplace lists a plugin from the MCP Instana Team that carries the Verified developer tier, the label given to plugins whose developers have had their identity verified by Anthropic. The marketplace page describes it with the phrase "MCP Instana Server for Observability," and the plugin's name is MCP Instana Server.